The `system.message` event of Claude Managed Agents, which appends privileged system-level context during a session, is limited to certain models. Six Fable and Mythos models are among them: Claude Fable 5, Claude Fable 5.1, Claude Fable 5.2, Claude Mythos 5, Claude Mythos 5.1 and Claude Mythos 5.2. Support is judged on the agent's primary model, so any of the six passes the model check when it fills that role.